**Q: I typed my address without the accent marks when entering my card for Claude. Surely something that small can't be why the payment failed?**

It can be. The billing address associated with your payment method needs to match the address your bank has on file, and even minor discrepancies can trigger a decline on a Claude purchase. A missing accent mark is one such discrepancy, and a misspelled street name is another. Look up exactly how your bank records the address, compare it with what you entered for the payment method, correct any differences in spelling or accents, and then attempt the payment again.